Last quarter the call themes brief reached the product team after planning had finished, because the CS lead who produces it in Claude Cowork forgot her calendar reminder. Themes are most useful when they land before planning.

A scheduled task in Cowork handles the timing. She types `/schedule` in the prompt, or opens Scheduled in the Cowork sidebar, and describes the recurring job:

```
/schedule Every Monday at 9am, if a new quarter folder exists under Calls, run /call-summary on the previous quarter's folder and write the themes brief there. Include a section on what's new versus last quarter.
```

Here `/call-summary` is the Sales plugin skill, customized by her, that clusters transcripts into themes. The task runs every Monday at 9:00 AM, and once a new quarter folder has appeared it writes the one-page brief for the previous quarter.